When a customer asks a Claude-powered support bot for their account balance or the details of their policy, the answer has to reflect real-time information. Retrieval over embeddings, the vector-based form of RAG (Retrieval Augmented Generation), falls short for this kind of question. What the chatbot needs instead is tool use, in which Claude signals the application to run a tool, so that the reply can be accurate and up to date.